"The older version supports per-agent tokens too, so our config should carry over," reasons a developer at a recipe-kit company whose menu-planning agents call a supplier tool. After the downgrade, the server won't start.

Support for the feature does not guarantee support for each option under it. The feature is workload authorization grants (WAG), in beta for self-hosted Claude Managed Agents, which lets the server get an OAuth access token for each agent. It is configured under `agent_identity.wag`. A release that lacks `client_id` under that setting can't start if `client_id` is set.

Before rolling back, the developer checks whether the target release has `client_id` under `agent_identity.wag` and, if it doesn't, takes `client_id` out of the configuration. Going back further has a wider limit: a 0.17 or earlier release has no grants and can't start with `agent_identity.wag` set at all.